**I assumed `r.Message.Content` on a successful Claude batch result was the reply as a string. My Go code disagrees. What am I missing?**

`Content` holds blocks, and the text lives inside the ones that are text blocks. For an `anthropic.MessageBatchSucceededResult` named `r`, range over `r.Message.Content`, assert each block to `anthropic.TextBlock` through `AsAny()`, and read the `Text` field:

```go
case anthropic.MessageBatchSucceededResult:
    for _, block := range r.Message.Content {
        if text, ok := block.AsAny().(anthropic.TextBlock); ok {
            fmt.Printf("[%s] %s\n", result.CustomID, text.Text)
        }
    }
```

This case sits inside `switch r := result.Result.AsAny().(type)`, where `result` is one item from the Message Batches API results stream. The `ok` check skips any block that isn't a text block.